`/draft-response` is the command that writes customer-facing replies in Customer Support, a plugin from the Claude marketplace that makes Claude a support co-pilot. The responses that the plugin drafts are professional ones, and they are tailored to two things: the situation at hand and the channel in which the reply will be used.

```
/draft-response
```